A user may see Claude's message about "unexpected capacity constraints" and then find nothing matching it when looking for a reported incident. That is expected. High system-wide demand is handled as ordinary load management, not as a technical fault, so capacity issues are left off the Claude status page at status.claude.com.